**Q: Java shop. Does `toolChoice` still let us require a tool call on Claude Opus 5.6?**

No. On the Messages API, Claude Opus 5.6 answers with a 400 error when `tool_choice` has type `any` or `tool`, and the token counting endpoint rejects those two types as well. The SDK spelling makes no difference: the field is `toolChoice` in Java and PHP and `ToolChoice` in C# and Go, and the rule covers all of them.

Set the type to `auto` and pair it with strict tool use or structured outputs. The prompt then has to state when the tool applies. With `auto`, Claude Opus 5.6 might not call the tool, so your code needs a path for a response without a `tool_use` block.

```json
{ "tool_choice": { "type": "auto" } }
```